Tomás has been handed a compliance API key and a group ID by his manager. Before he writes any application code, he wants one terminal command that shows who is in the group, and he is unsure where the key belongs.

The Claude API's List Compliance Group Members endpoint answers this, and Anthropic's curl example for it authenticates with a bearer token, meaning the key follows the word `Bearer` in the `Authorization` header:

```bash
curl https://api.anthropic.com/v1/compliance/groups/$GROUP_ID/members \
    -H 'anthropic-version: 2026-10-21' \
    -H "Authorization: Bearer $ANTHROPIC_COMPLIANCE_API_KEY"
```

Tomás sets two shell variables first. `GROUP_ID` holds the group's tagged ID, in the style of `rbac_group_abc123`, and `ANTHROPIC_COMPLIANCE_API_KEY` holds the key. A successful call returns status 200 with the members in a `data` array.